Before her team adopts a one-step way to ship changes, an engineering lead named Hana wants to know which shell commands it lists for Claude's use.

For the `/commit-push-pr` command in the commit-commands plugin, part of Anthropic's anthropics/claude-plugins-official repository, the answer is in the `allowed-tools` field of the frontmatter, the metadata block at the top of the command file:

```
allowed-tools: Bash(git checkout --branch:*), Bash(git add:*), Bash(git status:*), Bash(git push:*), Bash(git commit:*), Bash(gh pr create:*)
```

Hana counts six Bash patterns. Five are git commands: `git checkout --branch`, `git add`, `git status`, `git push` and `git commit`. The sixth, `gh pr create`, is the one that the command names for opening the pull request. The list lines up with the job the command describes: creating a branch if on main, committing, pushing to origin and creating a pull request.